**Which fields should my parser extract for Security posture attestation alerts?**

*I'm building the SIEM schema now and would rather not redo it later.*

All five of Anthropic's sample attestation rules read one Compliance API Activity Feed activity type, `org_security_control_attestation_updated`. Besides `type`, their queries use these fields:

- `status`, for `accepted_risk` and `control_failed`
- `action`, for `lapsed`
- `actor.type`, to tell a `user_actor` from a `system_actor`
- `actor.user_id`, for the allowlist and for per-person grouping
- `organization_uuid`, for grouping in the burst rule
- `id`, for deduplicating and counting
- `created_at`, for the burst rule's sliding window

Record your own storage time as well. The samples call it `stored_at`, and it is not a feed field.